**`cache_creation_input_tokens` is nonzero on every single Claude API response since I enabled top-level `cache_control`. Good sign or bad?**

Look at its companion field before deciding. `cache_creation_input_tokens` counts tokens written to the cache at a premium, and `cache_read_input_tokens` counts tokens served from it. In a growing conversation, writing the newly added part on each request is normal.

The bad pattern is writes on every request while `cache_read_input_tokens` never reaches the size of your full shared prefix. That combination is the signature of automatic caching placing its breakpoint after a unique per-request tail, such as retrieved rows or a one-off question, so you pay to store content nobody reads again. Replace it with an explicit `cache_control` marker at the end of the shared portion of the prompt.